A newspaper's editing assistant has accumulated guidance for dozens of situations: headline style, photo captions, sports tables, corrections. All of it sits in one system prompt that is creeping toward the 100K-character limit.

Claude Managed Agents gives this kind of material its own field. The optional `skills` array, passed to `agents.create()` when defining the agent, supplies customized "best-practices" context with progressive disclosure. One agent can carry a maximum of 500 skills.

The developer can keep the `system` field for the assistant's general behavior and move each body of house practice into a skill, so that caption rules and sports-table rules become separate entries. If one session needs a different set, session creation accepts `agent` in the form `{type: "agent_with_overrides", id, version?, ...}`, which can override `skills` for that session only.